`/thesis`, a slash command in the equity-research vertical plugin of Anthropic's anthropics/financial-services GitHub repository, works by pointing Claude to a skill named `thesis-tracker`. The instruction in the command file reads:

```
Load the `thesis-tracker` skill to create a new thesis or update an existing one with new data points.
```

That skill is therefore loaded in both cases the command handles: starting an investment thesis that does not exist yet, and revising one that already exists by bringing in new data points.